**A healthy CMEK key blocked by a firewall or allowlist**

A customer-managed encryption key (CMEK) can be healthy while Claude Platform requests still fail, because a KMS firewall or IP allowlist keeps Anthropic's request from getting through to your key management service. The remedy lies in the network rules: they must permit the IP addresses that Anthropic publishes. Anthropic support is the next step when those rules appear right. This failure arrives with HTTP status 400 and is named `cmek_key_network_blocked`.